Before approving the rollout, a budget officer at a transit authority asks one question: what limits how much any single employee can spend on Claude? The administrator had been thinking of asking managers to watch usage informally. In Claude for Government, seat tiers answer the question, because seat tiers set each person's spend limits. They differ from the optional spend cap that the tenant setup wizard can give to an organization. If the authority's tenant has one active organization, the administrator handles them in the **Seat tiers** step of the tenant setup wizard. With more than one, each organization's owner does so in their own organization setup wizard. After setup, the tiers are found by selecting **Switch to org view** in the page footer and going to **People > Tiers**.